# Code review: a provisioning script for Managed Agents on Amazon Bedrock

The bash script under review creates an agent in the Claude Managed Agents beta on Amazon Bedrock. `$BODY` holds the JSON request, with `model` set to the string `us.anthropic.claude-sonnet-5-5`.

```bash
RESPONSE=$(curl https://bedrock.$AWS_REGION.amazonaws.com/anthropic/v1/agents \
    -H 'Content-Type: application/json' \
    -H 'anthropic-version: 2026-10-21' \
    -H 'anthropic-beta: managed-agents-2026-04-01' \
    --aws-sigv4 "aws:amz:$AWS_REGION:bedrock" \
    --user "$AWS_ACCESS_KEY_ID:$AWS_SECRET_ACCESS_KEY" \
    -H "x-amz-security-token: $AWS_SESSION_TOKEN" \
    -d "$BODY")
MODEL=$(echo "$RESPONSE" | jq -r '.model')
SANDBOX_ROLE=$(echo "$RESPONSE" | jq -r '.execution_identity.role_arn')
```

**URL and headers: approved.** The POST goes to the regional `bedrock` host at `/anthropic/v1/agents`. The JSON content type, version `2026-10-21` and beta value `managed-agents-2026-04-01` agree with Anthropic's example request.

**Authentication: approved.** The call uses AWS SigV4 signing. `--aws-sigv4` takes `aws:amz:$AWS_REGION:bedrock`, `--user` joins the access key ID and secret key with a colon, and the session token travels in `x-amz-security-token`.

**`MODEL`: change requested.** The script expects to get back the string that it sent. Anthropic's example also sends a string, yet its response returns an object with `id`, `effort` (such as `{"type": "low"}`), `inference_geo` and `speed` (such as `"standard"`). Read `.model.id` instead.

**`SANDBOX_ROLE`: rename.** The name is wrong, because an agent's `execution_identity` is not the execution role of the session's sandbox. It is the IAM role that a session can take when its create-session request names none. `DEFAULT_SESSION_ROLE` describes it accurately.

**Null handling: no change.** Another reviewer asked about a null `execution_identity`. That value belongs only to an agent stored with no role, something no request can produce, so a successful create response here has a role. The script should still check for an error response before parsing.